**Screenshots replacing element targeting on a canvas app**

A drawing app rendered on a canvas may give the browser no stable handle for its buttons, and a long virtualized table or a page that redraws on scroll can have the same problem. Logs from an agent working there may show screenshots followed by clicks at coordinates rather than actions aimed at references such as `ref_3`. That fallback is expected in the browser use tool (`browser_toolset_20260801`), whose element references are best-effort.